**Is disabling the encryption key enough to lock Anthropic out?**

*Simplest kill switch I can think of: disable the key on our Google Cloud bucket. Surely Anthropic has no access after that?*

Some access remains. On a customer-owned bucket for Enterprise Frontier Safeguards (EFS, in beta), Anthropic's accounts are still able to list and delete objects with the key disabled.

Ending access means removing Anthropic's grants, the `google_storage_bucket_iam_member` resources named `object`, `list`, `bucket`, `review_object` and `review_bucket`, with a targeted `terraform destroy`. That is the last step of leaving the bucket. Before it, take all workspaces off the bucket, confirm that no new objects arrive, stop pipelines from applying the Terraform setup file, and get your Anthropic account team's confirmation that Anthropic has stopped using the bucket.